An engineer at a bike-rental startup keeps a reference sheet of every outside service that the team calls, with a row for its endpoints and its published data handling status. He is adding the agent that fixes bugs in the booking app's GitHub repository, and he wonders whether the repository feature has its own status.

For Claude Managed Agents (beta), one HIPAA entry covers everything: it is not eligible for HIPAA, and that applies to all Managed Agents sub-features. GitHub access, which mounts repositories in a session sandbox and connects to the GitHub MCP server, is one of those sub-features, so it is also not eligible.

The endpoints covered by these data handling terms are:

- `/v1/agents`
- `/v1/sessions`
- `/v1/environments`

His zero data retention (ZDR) column reads "not eligible" too, except for self-hosted Managed Agents under Legacy ZDR.